**`AgentToolContext`, `EnvironmentWorker` and what a worker must provide**

`AgentToolContext` and `EnvironmentWorker` fetch an agent's skills into `{workdir}/skills/` in a Claude Managed Agents (beta) `self_hosted` environment, and the fetch needs `client` and `session_id`. Built-in tools there also come from your worker, as the `EnvironmentWorker` default, `beta_agent_toolset(env)`, or the fixed set of the `ant` CLI. A `cloud` environment needs neither step from you: its tools come through `agent_toolset_20260401` and its skills download automatically.